**Incident review: a Ruby storage script sent the wrong credential**

*Background.* An operations group manages customer-owned storage, the part of Enterprise Frontier Safeguards (EFS, in beta) that keeps a workspace's Sealed Safety Data in the customer's bucket. Its script calls the Admin API through the Anthropic Ruby SDK. The findings apply equally to the Java and PHP SDKs.

*Finding 1: two credentials were in the environment.* The engineer had put an access token in `ANTHROPIC_AUTH_TOKEN`, but an older `ANTHROPIC_API_KEY` was still set. With both variables present, the SDK picks the API key, so the token was never sent. The wrapper now clears the key first:

```bash
unset ANTHROPIC_API_KEY
```

*Finding 2: the token requirements were not written down.* Each of these requests needs an access token with the `org:admin` scope, and the account behind the token must hold the admin role. Both conditions are now in the runbook.

*Finding 3: a later run returned a 401 error.* These tokens are short-lived. The response to a 401 is to obtain a fresh token.

*Finding 4: the attach step lacked the beta header.* The author assumed that the SDK handled every header. It does send the credential and `anthropic-version`, and it adds `anthropic-beta: efs-2026-10-01` to requests on External Storage, the API's record of a bucket. It does not add that header to workspace requests that set `inference_data_privacy`, which include attaching and detaching storage. The script now passes `efs-2026-10-01` to the SDK on those calls.